# Configuration review: a pinned proxy and the processes around it

A pull request for a Claude Desktop on 3P rollout adds this managed setting, described as "routes everything, including our scripts":

```json
{
  "egressProxyUrl": "http://proxy.example.com:8080"
}
```

**Reviewer, on the key.** The value is valid on Claude Desktop 1.44121.1 or later. It becomes the app proxy, which is the proxy from this key or `egressProxyPacUrl` when one is set and the OS proxy otherwise. The description overstates its reach.

**What it covers.** Sync of our configured plugin marketplaces uses the app proxy, resolved for the specific host, and so do the `aws` CLI calls the app makes for Bedrock sign-in. A marketplace's `credentialHelper` script is handed the proxy for the marketplace's host as `HTTPS_PROXY` and `HTTP_PROXY`, unless the environment that launches Claude Desktop already sets proxy variables. The built-in GitHub connector gets the app proxy for its API host (`api.github.com`, `api.<tenant>.ghe.com` on `ghe.com`, or a GitHub Enterprise Server host) each time the app starts its server, such as at launch or after sign-in. It would connect directly if the answer named only SOCKS proxies.

**Change requested, helper scripts.** Nothing is injected into `inferenceCredentialHelper`, `bootstrapHeadersHelper`, or helper scripts in `managedMcpServers` entries. They run with the app's environment. Any of them that needs the proxy should set it internally:

```sh
export HTTPS_PROXY=http://proxy.example.com:8080
```

**Change requested, local MCP servers.** Our `stdio` servers in `managedMcpServers` receive no proxy variables from the app. Add `HTTPS_PROXY` to each entry's `env`, or have `envHelper` print it. For entries managed in the admin console, use **Environment helper script**.